The startup check for a warehouse-picking assistant tries to enumerate workspaces and is refused, although its role allows `aws-external-anthropic:*`. The catch is the statement's `Resource`, which is a single workspace ARN. On Claude Platform on AWS, some IAM actions are account-scoped, and a workspace ARN constraint silently filters them out of the wildcard. `CreateWorkspace`, `ListWorkspaces`, the encryption key actions, and the account-scoped telemetry destination actions all drop out this way.

A service account that needs to enumerate workspaces gets its own statement:

```json
{
  "Effect": "Allow",
  "Action": "aws-external-anthropic:ListWorkspaces",
  "Resource": "*"
}
```

Added beside the workspace-scoped statement, it grants listing alone. Creating workspaces remains filtered out for that role.